**Step 7 of rfq-to-quote: the design step**

Step 7, called the design step, belongs to the rfq-to-quote skill in the Claude for Manufacturing plugin, published in the GitHub repository anthropics/claude-plugins-official. It builds an internal CAD model of the part that a customer wants quoted, so that the plant can estimate how long the part takes to make. The skill describes this model as an estimating aid. It is not the customer's design, it is never sent to the customer, and building it never changes the customer's drawing.